A renovation contractor, Elena, has finished working with one subcontractor and wants him off her materials schedule today. She also can't recall whether a new electrician ever accepted her invitation, and she had been tracking all this on a sticky note.

The Share menu of the Claude artifact keeps that list. Using Claude on the web or Claude Desktop, she opens the artifact and clicks "Share." People she invited by email (beta) appear under "Invited from outside your organization," and pending invitations show when they expire, so an expiry next to the electrician means he hasn't accepted yet.

From the same list, Elena can change someone's access, for example from Editor to Viewer, or remove them. Removing the subcontractor takes away his access right away.